**Set `DISABLE_PROMPT_CACHING_SONNET=1`, switched Claude Code to Sonnet 5, and I still see cache reads. Why?**

The likely reason is that Sonnet 5 isn't your default Sonnet version. `DISABLE_PROMPT_CACHING_SONNET` covers only your default version of Sonnet, not every model in the family. If your default Sonnet is Sonnet 5.6, the variable turns prompt caching off for Sonnet 5.6 and leaves it on for Sonnet 5. `DISABLE_PROMPT_CACHING_OPUS` has the same limit: it applies only to your default Opus version.

To turn caching off for a version other than your default, set `DISABLE_PROMPT_CACHING` to `1`. That variable disables caching for all models, so it affects more than the one version you are testing.